**Q: "Artifacts not imported yet" after a Claude Desktop on 3P import. Meaning?**

That list on the import's last screen names designs and slide decks that didn't arrive because the sessions in which you made them weren't imported. To get them into Claude Desktop on third-party (3P), go to **Settings > Import & export** and import the same zip file again. Where the import asks how far back to include sessions, choose a range that includes those sessions. The export has a similar rule: a design or deck made in a session that you left out of the export stays behind on the old device. Moving designs and decks needs Claude Desktop 18.19841.0 or later on both devices.